**Q: I turned on async tools for my Claude Managed Agents session. What actually happens when the agent calls a tool now, and can I watch it in the event stream?**

In a Claude Managed Agents session created with `async_tools={"type": "enabled"}`, the agent writes scripts that call its tools, and Anthropic's servers run those scripts. The scripts themselves are invisible to your client, because no event shows a script. What you can see are the calls: each tool call that runs has its usual events. A call to one of your custom tools still arrives as an `agent.custom_tool_use` event, for example. Build your client and your logging around those per-call events, since there is no script event to subscribe to.